When an engine is cut off partway through a query in a math-proof siege run, what it leaves behind has not been verified. Any proof in those notes counts only as a lead that needs checking. If the interrupted query was the verify report, its listed gaps deserve attention, while its missing verdict neither supports nor undermines the draft. Such notes are stored in `.partial.md` files, and this handling is set out in the FINALIZE BRIEF of `/math-proof:siege`, a skill in the math-proof plugin for Claude Code.